Seven managed-configuration keys cover app updates in Claude Desktop on 3P, the third-party deployment. All sit in the Telemetry & updates category and also work with the Admin Console. `disableAutoUpdates` is labelled "Block auto-updates", `installedUpdateEnforcementEnabled` is "Restart to apply installed updates", and `installedUpdateEnforcementHours` is "Installed-update enforcement window". `autoUpdaterEnforcementHours` appears as "Auto-update enforcement window", `autoUpdaterIdleRestartHours` as "Auto-update hold while Claude is in front", `updateViaUpdatesHost` as "Check for updates on releases.claude.com", and `releaseChannel` as "Release channel".